Before approving a new developer tool, a network administrator wants an inventory of the packet-filtering rules it will add to each Windows workstation.

Anthropic Sandbox Runtime (srt), in its alpha Windows support, isolates the network with two Windows Filtering Platform (WFP) filters, optionally three. They are installed machine-wide at each of `FWPM_LAYER_ALE_AUTH_CONNECT_V4/V6`:

- A PERMIT covers loopback destinations inside the configured proxy port range, which defaults to `60080–60089`.
- A BLOCK covers any connect whose token is the `srt-sandbox` account, the local account that sandboxed commands run as. That includes an AppContainer process started under the account.
- An optional second PERMIT covers loopback destinations on every port but one. It is absent unless srt was installed with `--allow-loopback`.

On a machine installed without that flag, the administrator should therefore expect two filters at each of the IPv4 and IPv6 layers.